Nadia supports several clients. One runs the Claude add-in through its own gateway, another does too but manages it centrally, and a third is on Claude for Government. She needs to know when each one's Outlook chats get wiped as a sign-in ends.

Claude for M365 has two events that delete Claude for Outlook data: signing out, and an account switch, where a different Claude account selects "Delete and continue". Which ones apply depends on the deployment:

- On a third-party platform connection, such as a gateway, only signing out deletes this data.
- If the organization manages the add-in from the Enterprise Admin Console, both events apply to its members.
- In Claude for Government, only signing out deletes this data.

In every case the deleted data cannot be recovered, because no server keeps a copy.